Prefilled assistant turns in code for Claude Opus 4.5 or 4.1 have to be deleted before it runs on Claude Opus 5.6. Sampling parameters come out too, for those two models and for Claude Opus 4.6. Forcing a tool call affects a wider group: Claude Opus 5, 4.8, 4.7, 4.6, 4.5, 4.1, and Claude Sonnet 5. In Messages API requests written for any of them, change the forced tool choice to `auto`.